A department head at an insurer runs a mixed group of four developers and twelve claims writers. The developers want Claude's help in their coding work, and the writers only draft and summarise in the apps. He wonders whether everyone must be given the same thing.

His company is on a legacy Claude Enterprise plan with two seat types, which are no longer available for new contracts:

| Seat type | Includes |
| --- | --- |
| Chat | Claude on web, desktop and mobile apps |
| Chat + Claude Code | All of Chat, with Claude Code access added |

The types can be combined within one organization. He gives Chat + Claude Code seats to the four developers, who need coding workflows, and leaves the writers on Chat.